`ANTHROPIC_WEBHOOK_SIGNING_KEY` is the environment variable holding the webhook signing key on the host of a webhook-triggered self-hosted worker for Claude Managed Agents (beta). Its value starts with `whsec_`, and the handler uses it to verify incoming payloads. Export it alongside `ANTHROPIC_ENVIRONMENT_ID` and `ANTHROPIC_ENVIRONMENT_KEY`. The environment key, not the signing key, authenticates the Python SDK client.

```bash
export ANTHROPIC_WEBHOOK_SIGNING_KEY="whsec_..."
```

```python
import os
import anthropic

environment_key = os.environ["ANTHROPIC_ENVIRONMENT_KEY"]
environment_id = os.environ["ANTHROPIC_ENVIRONMENT_ID"]
client = anthropic.AsyncAnthropic(auth_token=environment_key)
```